For groups defined in Okta, Microsoft Entra ID, or an equivalent system to appear in Claude Enterprise, Claude has to be able to read them and the provider has to push them. Reading requires a configured identity provider connection, since nothing syncs in its absence. Pushing requires a component on the provider's side of the sync, and groups will not arrive if it is missing. That component is the provisioning app.